CloudTrail's data events give you a record of deletes in an Amazon S3 bucket held for Claude's Enterprise Frontier Safeguards (EFS). After you turn them on for the bucket, each delete that a role makes produces an event naming the role and its source identity. Files removed by lifecycle expiry do not appear there. Consider also who shares the AWS account. A person able to create IAM roles, or holding wide S3 and KMS rights, can read transcripts, review files and file metadata, delete files and end Anthropic's access.